**Worked example: returning an hourly forecast as a bare array in MCP**

A weather tool on a Model Context Protocol (MCP) server needs to return this data:

```json
[
  { "hour": "09:00", "temp": 68, "conditions": "sunny" },
  { "hour": "10:00", "temp": 72, "conditions": "partly cloudy" },
  { "hour": "11:00", "temp": 75, "conditions": "cloudy" }
]
```

Before SEP-2106 (created 2026-01-06, status Final), `structuredContent`, the field that holds a tool's structured result, had to be an object, so developers wrapped such lists in a container object. The demo tool `get-weather-forecast` solves this exact case, which is the proposal's motivating example. It is one of three demo tools, alongside `find-by-id-or-name` and `get-count`, added to the `everything` server on the branch `olaservo/servers@sep-834-json-schema-2020-12` and published on npm as `@olaservo/mcp-server-everything-sep834@1.1.0-sep834.1`.

**Step 1: declare the result.** The tool's `outputSchema`, which describes the result's shape, has an array type at its root:

```typescript
z.array(HourlyForecastSchema)
```

In the proposal's TypeScript SDK reference implementation, the high-level `McpServer` API was updated to support array and primitive `outputSchema` values.

**Step 2: return the list directly.** The reference implementation accepts any JSON value in `structuredContent`, whether object, array or primitive. The tool therefore places the raw array `[{hour, temp, conditions}, ...]` there with no wrapper.

**Step 3: cover older clients.** A client that predates SEP-2106 may reject a non-object `structuredContent`. The proposal requires a server that returns an array or a primitive to also emit a `TextContent` block containing the serialized JSON, so the forecast goes out a second time as text.

SEP-2106 is a historical record of the accepted design, and the current MCP specification is authoritative.